A vinyl record store's PHP assistant searches long liner notes for Claude. Its developer builds the tool results by hand and pushes only those, assuming the SDK will still record Claude's own turn.

That assumption fails in the PHP SDK's tool runner (beta), the helper that normally appends each turn to the conversation automatically. A call to `$runner->pushMessages()` flags the state as mutated, and the runner then skips its automatic append for that turn. The caller has to supply both messages, in order: the assistant turn first, then a user message holding the results.

```php
if ($toolResults !== []) {
    $runner->pushMessages(
        ['role' => 'assistant', 'content' => $message->content],
        ['role' => 'user', 'content' => $toolResults],
    );
}
```

This code sits inside `foreach ($runner as $message)`. `$toolResults` is the list of `tool_result` arrays built for that turn, each of which can carry extra fields such as `cache_control` for prompt caching.